While tidying the home directory of a headless Linux build box, an administrator named Beatriz finds `~/.mcp-inspector/secrets.json` with readable tokens in it. On her laptop the same tool left no such file.

The file belongs to the MCP Inspector, the testing tool for Model Context Protocol (MCP) servers. It stores secrets, meaning OAuth tokens, OAuth client secrets and stdio `env:` values, in the OS keychain when one is available. Without a keychain it saves them to `~/.mcp-inspector/secrets.json`, unencrypted unless a key is supplied. That fallback applies to Linux without libsecret or a Secret Service, headless and SSH sessions, Termux, and containers with a mounted volume.

Beatriz has three options on the build box: get a keychain back, supply a key so that the file is encrypted, or keep secrets in memory only.